Staff at a school district keep asking for access to the same Zoom app, and Oluwaseun, who runs the help desk, wants to handle those asks from a script.

The Zoom Marketplace API covers this with one path and three methods, plus a separate setting. The Zoom plugin in Anthropic's `knowledge-work-plugins` repository lists them:

```
GET   /marketplace/apps/{appId}/requests
PATCH /marketplace/apps/{appId}/requests
POST  /marketplace/apps/{appId}/requests
POST  /marketplace/apps/{appId}/preApprove
```

GET gets the app's user requests (`getAppUserRequests`). PATCH updates the app's request status (`updateAppRequestStatus`). POST adds app allow requests for users (`AddAppAllowRequestsForUsers`). The last call, to `preApprove`, updates the app's pre-approval setting (`Updateapppreapprovalsetting`).

Oluwaseun's script can read the requests with GET and then change their status with PATCH, using the base URL `https://api.zoom.us/v2` and the app's ID in place of `{appId}`.